A correct O(1) algorithm did not earn a PASS in the run published with the Claude Cookbook evaluator-optimizer recipe (December 2024). The first Python `MinStack`, with `push(x)`, `pop()` and `getMin()`, drew NEEDS_IMPROVEMENT for silent handling of an empty stack, missing type hints, absent docstrings and no input validation. The revision raised `IndexError` on an empty stack, added type hints and docstrings, and checked the input type as shown below. The recipe calls this example its iterative coding loop.

```python
if not isinstance(x, int):
    raise TypeError("Input must be an integer")
```